**Q: Someone told me the CoinMarketCap plugin for Claude even has a tool with US equities in its name. Is that true, and what else covers events and analysis?**

It's true. The tool list of the CoinMarketCap plugin in the Claude marketplace includes `us_equity_upcoming_event_calendar`. Another events tool on the list is `get_upcoming_macro_events`. For news and narratives, the plugin lists `get_crypto_latest_news` and `trending_crypto_narratives`. Two tools are named for technical analysis: `get_crypto_technical_analysis` and `get_crypto_marketcap_technical_analysis`. The listing's description says the plugin's technical analysis works with moving averages, MACD, RSI and Fibonacci levels.